**Getting an answer back from a session on another computer**

If you want a Claude Code session on another of your machines to respond, for instance to report whether a migration finished, timing matters. A cross-session message normally reaches the other Claude with the sender's name and a reply address. Sent from an unconnected session, the cross-machine message lacks that address and can't be answered. The required step comes before Claude sends the message: connect the sending session to Remote Control.